**A channel setup error still leaves setup events**

A channel setup error from the Claude Tag API (beta, Claude Enterprise only) doesn't mean the Activity Feed stays empty. The request set the Slack channel up before it returned the error, so the feed records `ccr_agent_created` and `ccr_agent_slack_binding_created`. That is the same pair of events recorded by any request that sets a channel up.